**Decision guide: does Hermoso Social Scheduler fit your channels and workflow?**

Hermoso Social Scheduler is a Claude marketplace plugin for publishing and scheduling posts. These questions compare a user's needs with what its listing states.

*Are your social networks covered?* The listing names YouTube, TikTok, Facebook, Instagram, Threads, X, Bluesky, LinkedIn, Pinterest and Telegram. On each of these, the plugin publishes and schedules to your own connected account.

*Do you also post outside those networks?* The plugin can post to WordPress, Webflow, Wix, a Shopify blog, Google Business Profile, Slack, Discord and Whop. The listing's condition for these is that the account is connected.

*Do you want to review content before it runs?* The listing states: "Each post and change is shown as a preview and runs only after you approve it." The rule covers new posts and changes alike, so both wait for your approval.

*Does it matter to you who writes the wording?* You can ask Hermoso to fit a single caption to each channel. The listing discloses that the version produced by that request is written by an AI model. The disclosure is tied to the request to adapt a caption. Because posts are previewed before they run, a post carrying an AI-written caption reaches you for approval before it goes to a channel such as LinkedIn or Discord.